**Q: Responder yes/no as the primary endpoint. The clinical-trial-protocol skill just runs a chi-square, doesn't it?**

Chi-square is only the alternative. For a binary primary endpoint, Anthropic's clinical-trial-protocol skill (anthropics/life-sciences) specifies logistic regression as the method:

```
logit(P[success]) = Intercept + Treatment + [Covariates]
```

The plan reports the odds ratio (OR) with a 95% confidence interval and a p-value from a Wald or likelihood ratio test. It also reports the risk difference and the relative risk. As the alternative procedure, the skill lists a chi-square test, or Fisher's exact test if counts are below 5.